`cannot ask for confirmation without a terminal; re-run with --yes to apply, or --dry-run to see the plan only` is the message with which `ant apply`, the `ant` CLI command for managing Claude API resources as files, stops when no terminal is attached. The plan is printed first. In CI, add `--yes` and name the project directory as well, because a bare `ant apply --yes` handles only files that the lockfile `claude-lock.json` already tracks and skips new ones.

```bash
ant apply --yes .
```